A solo general counsel at a young company asks for a board approval of a new treasurer. He has set up no folder of past approvals and has shared no example.

In Anthropic's claude-for-legal repository, the corporate-legal plugin's written-consent skill has a no-precedent hard stop for this case. It applies when two conditions are both true. First, no consents repository is configured under `## Board & Secretary` in the practice profile. Second, no seed consent (an earlier consent used as a format sample) has been provided, either uploaded in the session or referenced under Consent format with resolution, recital and authorisation language extracted from a specific seed.

When both hold, the skill tells Claude to stop before drafting. Claude is not to start Step 1 intake, draft from a generic template or "get started" with a filler format. It outputs a block headed "No precedent available — stopping before draft." and waits.